**Q: Our support bot puts the same long product manual in front of each customer's question. I added `cache_control` to the very last block of the prompt, yet the Claude API never seems to read from the cache. What went wrong?**

Your breakpoint (the `cache_control` marker) sits too late. Prompt caching is a prefix match: the cache key comes from the exact bytes up to the breakpoint. With the marker after the customer's question, the question is part of the key, so each request writes its own distinct entry and no later request ever reads it.

Move the marker to the end of the manual, where the shared content stops. The same placement applies to any large fixed preamble, such as few-shot examples, retrieved documents or instructions, that precedes a changing final question.